A valuation analyst notices that one token's value looks odd and wonders whether someone typed in a price by hand or whether data is missing. She pulls the TRES Finance Asset Fiat Values report (DAILY_ASSET_PRICING). For its raw_data tab, the playbook of the tres-report-analyzer skill in the TRES Finance plugin for Claude Code tells Claude to list assets whose Price Source is "manual", which marks manually overridden prices, and to look for missing hours in the hourly data. Claude also reports the date covered and the number of unique assets with pricing, and finds the largest price swings within the 24-hour period by comparing max and min for the same asset. A cross-platform comparison is included too, because the same asset on different platforms should have similar prices.